# Code review: environment variables for Claude Code auto mode behind a gateway

A teammate proposes this change to stop denied actions in background sessions on Claude Code v2.1.337:

```bash
export CLAUDE_CODE_AUTO_MODE_SERVER=0
export CLAUDE_CODE_DISABLE_EXPERIMENTAL_BETAS=1
```

**Comment 1: the denials are expected behavior.** Auto mode checks actions before they run. When it can't check them, v2.1.337 or later denies the action instead of asking in background sessions, `-p` runs, agent teammates' split panes, Desktop routines and, by default, the Agent SDK. The same happens if `autoMode.soft_deny` or `autoMode.hard_deny` rules come from managed settings or `--settings`.

**Comment 2: line 1 won't help.** The `0` can turn the server's checks off, and it doesn't stop approval prompts or denials. `CLAUDE_CODE_AUTO_MODE_SERVER` is also a temporary setting that a later release may remove.

**Comment 3: line 2 can disable the checks too.** Before February 16, 2027, this variable turns the server's checks off when `CLAUDE_CODE_AUTO_MODE_SERVER` is unset, apart from the exceptions documented for disabling pre-release capabilities. Keep it only if the LLM gateway needs it.

**Requested change.** On v2.1.337 or later, first have the gateway pass the server's checks through, then drop the variables:

```bash
unset CLAUDE_CODE_AUTO_MODE_SERVER
unset CLAUDE_CODE_DISABLE_EXPERIMENTAL_BETAS  # only if the gateway doesn't need it
```

Restart Claude Code afterward, since `/clear` isn't enough. With the gateway fixed and the `0` removed, new sessions use the server's checks again.